A help-desk lead hears that an administrator changed a Claude setting this morning, yet one user still sees the old behavior. Before troubleshooting the laptop, he needs to know how updates are supposed to arrive.

In Claude Desktop on third-party (3P), the answer depends on how the organization delivers its configuration:

- **Enterprise Admin Console** (hosted by Anthropic): the administrator saves the change in the console. Running apps pick it up at their next check and, for most settings, ask the user to relaunch.
- **MDM profile**: the administrator exports and pushes an updated profile.
- **Bootstrap server** (an HTTPS endpoint that the organization operates): the administrator changes the server's response, and devices pick it up at the next fetch, with no profile push.

His company uses the console, so he asks the user whether a relaunch prompt is waiting.